A `tool_use` block is what a Claude API response contains when Claude uses a user-defined tool, meaning a tool that the developer has described with a name, a description and a JSON Schema for its inputs. The block carries the input that Claude provides for the call. The API does not run the tool. Your code has three jobs: execute the tool with that input, send the result back in a `tool_result` message, and continue the conversation.